**The channels notice under the Claude Code startup banner**

The channels notice is a dim line that Claude Code prints below its startup banner once a session opens with development channels. It lists the channels that were passed on the command line. Channels, in research preview, are MCP servers that push outside events into the session. For `claude --dangerously-load-development-channels server:webhook`, the notice reads:

```text
Channels (experimental) messages from server:webhook inject directly in this session · restart without --dangerously-load-development-channels to stop
```